**Q: When Anthropic's k12-lesson-differentiation skill tiers a math lesson, does each group start with the same kind of representation?**

No. The skill's math reference (`references/math.md` in the anthropics/k12-teacher-skills repository) gives each tier its own entry point on the CRA sequence, which stands for Concrete, Representational, Abstract. The Below tier begins at Concrete, meaning a manipulative or physical model, and moves to Representational, meaning a diagram or visual model. The At tier begins at Representational and moves to Abstract work, which is symbolic or numeric. The Above tier begins at Abstract and moves to a step called Connection: a generalization, a structural insight, or a forward standard. This table of entry points is part of rule R3, which routes below-level students up to grade-level work.